**Zoom Video SDK for Web: `lockShare(true)` means only the host can share, and `false` opens it back up to everyone. Correct?**

Correct. `lockShare` is a method on the media stream returned by `client.getMediaStream()`, and it takes a boolean. Passing `true` locks screen sharing so that the host alone can share, while passing `false` unlocks it so that anyone can. The method is host-only, so locking and unlocking are the host's to do.

```javascript
await stream.lockShare(true);  // Only host can share
await stream.lockShare(false); // Anyone can share
```

On the participant side, the partner-built Zoom plugin's screen-share guide advises checking `stream.isShareLocked()`, along with `stream.getSharePrivilege()`, before attempting to share.